`caller` appears on web search blocks when Claude uses dynamic filtering, which means writing and running code that filters search results before they reach the context window. Each nested `server_tool_use` and `web_search_tool_result` pair carries the field, and it points to the code execution call responsible for that search. The same Messages API response also holds the code execution tool's result blocks. Dynamic filtering needs `web_search_20260209` or later, with a Claude 4.6 or later model or Claude Mythos Preview. Microsoft Foundry and Claude Models on Google Cloud (Google managed) offer only `web_search_20250305`, without it.

```json
{"type": "web_search_20260318", "name": "web_search"}
```